An associate at a buyout fund asks who holds the shares of a company her team might approach. A colleague's older profile had a box for this filled with blanks, which told her nothing.

The Ownership Snapshot in the Investment Banking / M&A tear sheet, defined by S&P Global's tear-sheet skill in the anthropics/financial-services repository on GitHub, is a compact block that appears only when the data tools return institutional ownership, an insider ownership percentage or top holders. It lists the top 3-5 institutional holders by ownership percentage, if available, and gives insider ownership as one aggregate percentage. For a PE-backed company, meaning one backed by private equity, it names the sponsor, the acquisition year and the ownership stake. If the tools return no ownership data, the skill says to omit the block entirely rather than show placeholders.